A bike-repair shop's assistant can read manufacturer pages and check the shop's parts shelf. A mechanic asks for both at once, and the reply returns almost instantly with two requested calls and no page text.

This is how the Claude API handles a server tool (`web_fetch`, run by the API) and a client tool (run by the shop's code) in the same group of parallel tool calls. The API does not run the server tool; it returns immediately so the client tool can go first. `stop_reason` is `"tool_use"`, not `"pause_turn"`, and `content` has both call blocks but no result block for the fetch:

```json
{
  "stop_reason": "tool_use",
  "content": [
    {
      "type": "server_tool_use",
      "id": "srvtoolu_01HxbWnMRmbWyMfUtJKC45rA",
      "name": "web_fetch",
      "input": { "url": "https://example.com/article" }
    },
    {
      "type": "tool_use",
      "id": "toolu_01PjgRJLbXrXEMZwDNYLnBqk",
      "name": "check_parts",
      "input": { "part": "chain" }
    }
  ]
}
```

The fetch runs after the shop returns its `tool_result`.